Having traced some flagged Claude messages to a contractor, the developer of a construction-estimating app assembles a folder with the person's name, screenshots and the full conversation, intending to attach all of it to the reply. None of that is required.

Under Enterprise Frontier Safeguards (beta), the report is a Safety Case, and the Safety Case Response says whether you found a violation. You don't need to share names, evidence, or Transcripts, the records of the flagged messages, with Anthropic. Extra details are optional, and anything you decide to include in the response becomes part of the Safety Case.

The same holds if the developer first asks the Anthropic account team for help. Quoting the Safety Case's ID lets Anthropic find the right one, and no Transcript has to be quoted or provided.